A genealogy site's research agent calls a tool that returns entire parish registers, and one export weighs 12 MiB. The developer plans to double the size limit in the config so that the whole export fits.

Doubling it won't work in self-hosted Claude Managed Agents. The setting `mcp.max_result_bytes` (environment variable `CMA_MCP__MAX_RESULT_BYTES`) is the most bytes of one MCP tool result that a session keeps, and the server drops the rest. Its default is `8388608`, which is 8 MiB. Even with a higher value, the server refuses a response over 8 MiB.

Lowering the value is what has an effect: a session then keeps less of each result, down to the minimum of `1024`. For the 12 MiB register, the developer should change the tool to return smaller pieces, each within 8 MiB and within the configured limit.